**Comparison: environment, agent and session parameters in Claude Managed Agents (Python)**

Three creation calls under the Python client's `beta` namespace accept different settings, and knowing which call takes what tells a developer where a change is made.

| Call | What it accepts | What comes back |
|---|---|---|
| `client.beta.environments.create` | `name`, `config` | an `id` beginning with `env_` |
| `client.beta.agents.create` | `name`, `model`, `system`, `tools` | `id` and `version` |
| `client.beta.sessions.create` | `agent`, `environment_id`, `async_tools` | `id` and `status` |

Network settings belong to the environment. Inside a cloud `config`, `networking` can have the type `"limited"`, accompanied by the true-or-false flags `allow_package_managers` and `allow_mcp_servers`.

```python
import anthropic

client = anthropic.Anthropic()

environment = client.beta.environments.create(
    name="my-dev-env",
    config={
        "type": "cloud",
        "networking": {"type": "limited", "allow_package_managers": True, "allow_mcp_servers": True},
    },
)
print(environment.id)  # env_...
```

The model, the system prompt and the tools belong to the agent, which is reusable and versioned. A session joins an agent to an environment, and it can name the agent in two plain ways, where `agent` is the object returned by `client.beta.agents.create`:

```python
by_id = client.beta.sessions.create(
    agent=agent.id,
    environment_id=environment.id,
    async_tools={"type": "enabled"},
)

by_id_and_version = client.beta.sessions.create(
    agent={"type": "agent", "id": agent.id, "version": agent.version},
    environment_id=environment.id,
    async_tools={"type": "enabled"},
)
```

The first passes only the ID string; the second passes a dict with the ID and the version. One exception crosses the agent and session rows of the table. A session that needs its own `model`, `system` or `tools` uses a further form of the `agent` parameter, `agent_with_overrides`, and whatever it overrides is limited to that single session.